Random selection is the default sampling method for transaction-level controls with large populations in the `audit-support` skill of Anthropic's finance plugin. The tester defines the population as all transactions subject to the control during the period, numbers each item sequentially, and uses a random number generator to pick the sample, so that all items have equal probability. The skill lists its advantages as statistical validity, defensibility and no selection bias. Its disadvantages are that it may miss high-risk items and requires a complete population listing.